Priority Tier commitments made on Claude Haiku 4.5 do not follow an organization to Claude Haiku 5.5, because the newer model has no Priority Tier support. Swapping the model ID to `claude-haiku-5-5` and completing the code changes for the Messages API does not settle this. The organization needs a separate capacity plan for the traffic it intends to send to Claude Haiku 5.5.